Skill files, the markdown instructions that teach Claude how to do a task, are treated as served content in Anthropic's Slack analytics agent: they are refreshed continuously rather than shipped once and forgotten. Anthropic's data team called this "the single most important architectural decision we made" in August 2026. In that deployment, Claude Tag's runtime mounts the `skills/` directory of the team's data repo and re-reads it on every conversation. The agent reads those markdown files the same way it would read any project file.